**After moving to `ant` 2.17.0, our parser for `--format yaml` list output fell over. What should we have used?**

Use `--format jsonl`. In version 2.17.0 of the Anthropic CLI, the `yaml` form of lists and streams changes to one YAML list, so code written for the earlier shape may no longer match. For scripts that read lists or streams, `jsonl` is the format to parse:

```sh
ant beta:sessions:events list --session-id session_01... --format jsonl
```

YAML still has a job. When a person wants to see the events of a live `stream` command as they arrive, the choice is `--format yaml` with `-r` (`--raw-output`) left off. So pass `jsonl` in your parser, and keep `yaml` without `-r` for watching a stream.